**Q: I'm routing the Claude for Microsoft 365 add-ins through LiteLLM to Azure AI Foundry. I assume `api_key` is the only place the Azure key goes?**

A: No, the example configuration passes it twice: as `api_key` and as an `x-api-key` header under `extra_headers`. Azure AI Foundry is the former name of Microsoft Foundry. This `config.yaml` routes to Claude Opus 4.7 there, using the `azure_ai/` prefix and an `api_base` ending in `/anthropic`:

```yaml
model_list:
  - model_name: claude-opus-4-7
    litellm_params:
      model: azure_ai/claude-opus-4-7
      api_base: https://your-resource.services.ai.azure.com/anthropic
      api_key: os.environ/AZURE_API_KEY
      extra_headers:
        x-api-key: os.environ/AZURE_API_KEY

litellm_settings:
  drop_params: true

general_settings:
  master_key: os.environ/LITELLM_MASTER_KEY
```

Set `LITELLM_MASTER_KEY` before launch, because without a master key the proxy accepts every request unauthenticated. LiteLLM is a third-party proxy that Anthropic doesn't endorse, maintain or audit. Avoid its PyPI versions 1.82.7, 1.82.8 and 1.107.0, which contained credential-stealing malware.